**Support reply: "Claude sometimes answers in prose, but my router needs a tool call"**

*The ticket.* A developer routes incoming orders with the Claude API and the Python SDK. Each response must name one handler tool. They turned off parallel tool use (several tool calls in one response) with `tool_choice` type `auto`, and they still get occasional text replies with no call.

*The reply.* Type `auto` leaves Claude free to answer in text, so it suits cases where a text-only reply is acceptable. When one call has to happen, switch the type to `any` or `tool` and keep `disable_parallel_tool_use` set to true in the same `tool_choice` object. Claude then calls exactly one tool. Here is the request on Claude Opus 5, which supports forced tool use:

```python
client = Anthropic()

response = client.messages.create(
    model="claude-opus-5",
    max_tokens=1024,
    tools=[
        {
            "name": "route_order",
            "description": "Send an order to a warehouse queue",
            "input_schema": {
                "type": "object",
                "properties": {"queue": {"type": "string"}},
                "required": ["queue"],
            },
        }
    ],
    tool_choice={"type": "any", "disable_parallel_tool_use": True},
    messages=[{"role": "user", "content": "Route this order: 2 desks, Lyon."}],
)
print(response.content)
```

Check model support before shipping. Models without forced tool use return a 400 error for both `any` and `tool`. On such a model, go back to `auto`, accept "at most one tool call", and handle the text-only case in your router.

You mentioned that the warehouse team calls Claude from Go. Their field is spelled `DisableParallelToolUse`, as it is in C#, and Java and PHP spell it `disableParallelToolUse`. The field always belongs to `tool_choice`, never to the top level of the request.